To log a partly failed Slack channel setup in the Claude Tag API, a beta limited to Claude Enterprise organizations, read three levels of the JSON response. Outermost are `request_id`, the `error` object and a `type` of `"error"`. One level down sit `message`, `details` and a second `type`, for instance `invalid_request_error`. Deepest are the specific cause, such as `slack_channel_set_up_settings_refused`, and the new channel's ID, such as `slch_011CZkZmRt4vNq8sHbYw2KdX`. Their full paths are `error.details.error_code` and `error.details.slack_channel_id`.